The Claude for Nonprofits plugin is a set of skills and integrations for Claude, built with about 30 nonprofits in Anthropic's design partner circle. It comes pre-installed for every verified nonprofit. The plugin contains 14 skills, which cover four areas: knowing your organization, marketing, your team, and fundraising.